**Local MCP servers that stay stopped after the switch is re-enabled**

An administrator might re-enable local MCP servers in the Enterprise Admin Console and hear that some of them still don't start in Claude Code. The explanation is an allowlist that was added to the JSON on the **Claude Code** page while the switch was off. Claude Code keeps following that JSON after **Allow local MCP servers** is on again, and local servers missing from the list remain stopped. The list to review is `allowedMcpServers`.